**Finding out which machine a Claude Code record came from**

A university research lab has shared workstations, and Dr. Okafor, who administers them, sees the same user name on telemetry from several machines. She wants each record to name its computer.

In the organization's JSON settings in the Enterprise Admin Console, she sets `OTEL_RESOURCE_INCLUDE_HOST` to `1` inside `env`. Claude Code in the terminal then adds the computer's name as `host.name` and its ID as `host.id` to each OpenTelemetry record. This requires Claude Code 2.1.336 or later.

Her value takes precedence: it replaces whatever the developer's own settings or the computer's managed settings say for that variable. It also applies when the console has no **OTLP endpoint** (the organization's collector address). In that case, the computer's name goes to whichever collector the developer's or the computer's settings name.